**No Fable or Mythos entry under Azure hosting: where next?**

A developer scans the adaptive thinking models for Microsoft Foundry (hosted on Azure), hoping to find Claude Fable 5.1, and sees only Opus, Sonnet, and Haiku names. Neither Claude Fable nor Claude Mythos is on that list in any version. To have those models decide for themselves how much to reason on each request while staying on Foundry, call the Messages API on Microsoft Foundry (hosted on Anthropic), which lists 5.2, 5.1, and 5 of both families.